Both `claude-haiku-5-5` and `claude-sonnet-5-5` can decline the same Claude API request. A retry loop written in your own code then has no further model to call, so it finishes holding the response from the final model in its list. Your app should display its own message to the user at that point. The condition to test for is a `stop_reason` still equal to `refusal` once the loop has ended, the case summed up as the last refusal standing.